`last_event_ts` is the value that a Zoom webhook event processor should keep, according to "Meeting + Webhooks + OAuth Refresh Orchestration", a guide in the partner-built Zoom plugin for Claude (repository anthropics/knowledge-work-plugins). It belongs to the guide's rule on event ordering, which has three parts: accept out-of-order events, keep `last_event_ts`, and reject stale writes when necessary. In the guide's design, `WebhookIngress` validates and enqueues the events that Zoom sends, and `ProjectionWorker` is the component that applies them to meeting state.